After an incident, a review meeting or a pass through the incident's action items needs prepared material. Five components make up what the Rootly plugin for Claude assembles for this purpose: metadata with its sources, a timeline, evidence of impact, questions for facilitation, and proposed actions. This Rootly post-incident review comes from the plugin's retrospective skill.